Prompt writing is new to the backend engineer at a ski resort, who has until the season opens to sort guest emails about lift passes, lessons and lost gear. She knows the categories well but not how to phrase the instructions for Claude.

Claude can write the first draft for her. The Claude Cookbook includes a metaprompt recipe for this purpose, the notebook `misc/metaprompt.ipynb` in the `anthropics/claude-cookbooks` repository. It opens in Google Colab:

```text
https://colab.research.google.com/github/anthropics/claude-cookbooks/blob/main/misc/metaprompt.ipynb
```

The result is a first draft, so she can compare it with Anthropic's example ticket routing prompt. That prompt contains the text of the support request and asks Claude for two things, a one-sentence summary of the request and its intent, which is the category label. It also gives Claude a role, lists the valid intents and includes examples of the output format.